Whether a lookalike product copies something a design patent actually claims depends on which part of the drawing it resembles. Features drawn in solid lines are claimed; those drawn in broken lines are only surrounding context and are not claimed. Sorting the alleged copying into one category or the other is a step in the design patent output of infringement-triage, a skill in Anthropic's ip-legal plugin from the claude-for-legal repository. Claude is told to flag the answer rather than assess infringement.